**Nesting of `group` when grouping by `tags.claude_apps[cost_code]`**

A row's `group` stores its tag value three levels down: `tags`, then `claude_apps`, then the tag key. In a Usage and Cost Analytics API report with chat and session tags (beta, eligible Claude Enterprise organizations), it looks like this:

```json
{ "tags": { "claude_apps": { "cost_code": "CC-4410" } } }
```

With the Python SDK, `rows` being the result of `client.beta.organization.analytics.cost.list`, the value is read per row:

```python
for row in rows:
    tags = row.group.tags or {}
    cost_code = tags.get("claude_apps", {}).get("cost_code")
```